Three things were out of reach for Claude Code's hooks: rewriting events, drawing new UI, and replacing features. Hooks supplied only part of the control developers wanted, and Anthropic said developers had been asking to shape Claude Code without waiting on the company to ship each feature. Anthropic's answer was a kind of small TypeScript function that can do all three. It posted the design on GitHub ahead of launch to collect developer feedback, then released the functions as mods.